**Q: Claude Desktop says "Your Claude Console sign-in will stop working after a future update". Should I avoid updating?**

An update doesn't stop the sign-in unless `enforceConsoleSignInOrgList` is `true` in the managed profile. The notice appears on Claude Desktop 4.23118.0 and later versions before 5.11492.0, for a user who selected a Claude Console organization that `forceLoginOrgUUID`, the key listing allowed organization IDs, leaves out.

If an administrator sets `enforceConsoleSignInOrgList` to `true`, version 5.11492.0 or later refuses the unlisted organization. You can avoid that by asking the administrator to add your Console organization's ID to `forceLoginOrgUUID`, or by signing in to a listed organization. After a switch, earlier data can stop appearing in the app unless `deploymentOrganizationUuid` is set.